**Q: Our feature-flag system swaps in a new system prompt whenever we deploy. Since the last deploy, some live Claude Opus 5.6 chats fail with a 400. Is that related?**

It likely is. On the Claude API, editing the system prompt of a Claude Opus 5.6 conversation that is already underway can fail the prefix check, and the request then returns a 400 error.

Treat old and new conversations differently. Conversations that start after the deploy get the revised system prompt. Conversations already in progress keep the system prompt they began with, and any instructions you need to add go into a new message in that conversation. In practice, your flag should decide the system prompt once, when a conversation is created, and not on each turn.